`GeneratedTestConformanceTest` is a test in `anthropic-sdk-csharp`, Anthropic's official C# SDK repository, that notices when `[Fact]` has come back on generated `*ServiceTest` methods that should not carry it. It only prints a warning and does not fail. The situation arises because codegen re-adds `[Fact]` to the methods it regenerates, including those wrapped in a `*MultiClientTest`, whose `[Fact]` is meant to be removed. Contributors need to re-strip the attribute from wrapped services after a codegen update.